**Signing off scaffolding from site photos**

A construction software company wants foremen to photograph erected scaffolding and receive an automatic "safe to climb" stamp. In trials, Claude Opus 5.6 described braces and planks convincingly, and the product manager suggests removing the inspector from the process.

Vision on the Claude API can assist, but it should not make this decision alone. Claude's reading of an image always needs careful review and verification, most of all when the stakes are high. Tasks that demand perfect precision, or that involve sensitive image analysis, should not be handed to Claude without human oversight, and a missed coupling on a scaffold is a high-stakes error.

The team reshapes the feature. Photos go to the Messages API as `image` content blocks, Claude Opus 5.6 lists what it observes, and a qualified inspector compares those notes with the structure before approving anything.